**Limiting one runner container's processes and threads on Docker**

When a Claude Code self-hosted runner (the process that runs cloud sessions inside your network) lives in a Docker container, its process limit has the scope of that single container. Both threads and processes use up the allowance, which the kernel keeps in the cgroup file `pids.max`. To choose the number, pass `--pids-limit` to Docker, or add `pids_limit` if you define the runner in a Compose file. Team and Enterprise plans have access to self-hosted environments as a public beta.